**What is Warp, and where does it sit on the Claude Marketplace?**

Warp is a partner product on the Claude Marketplace, listed under the category Agentic Infrastructure and labeled "Powered by Claude." Its listing sums up the product in one line: "Warp helps engineering teams build self-improving cloud software factories with open, flexible infrastructure." A software factory, in Warp's sense, is a set of specialized agents orchestrated to automate engineering workflows such as issue triage, implementation, code review and verification. The intended users are engineering teams, and the description is Warp's listing's own account of what the product offers.